During verification of a Claude Enterprise MCP tunnel, separate what the proxy logged before the member clicked **Connect** from what it logged for the tool call. For the tool call, anything apart from `200` or `202` in the `status` field of the `mcp-proxy` log sends you to find where the request failed. Ahead of sign-in, one status is normal and calls for no fix: `401`.